**No shared key for the text that Claude writes**

A handler that looks for written text under one common key will not cover all file changes from the Claude Messages API text editor tool (`str_replace_based_edit_tool`). The key differs with the operation. When Claude makes a new file with `create`, the body comes in `file_text`. An addition to an existing file through `insert` comes in `insert_text`. A swap through `str_replace` involves two strings, so the text being removed is `old_str` and its replacement is `new_str`.